Dmitri looks after developer tooling at an insurance company whose engineers connect to Anthropic through a gateway. After an update, two of them forward him notices saying that a safety feature is going away, and he wants to know who sees them and why.

Claude Code 2.1.339 added two warnings about auto mode. The first says that auto mode's built-in safety check is ending. A server-side check replaces it, and the warning appears in sessions that connect to Anthropic directly or through a gateway and don't get that server-side check.

The second warning is about hooks that edit tool input. It describes what will change for them after the built-in check ends, and it is for sessions that connect to Anthropic directly or through a gateway. If Dmitri's team has such hooks, that second warning is the one to read for the coming changes.